Someone who maintains lecture-hall equipment has an idea for software to run it but has never written Python. A similar case appears in Anthropic's case study of Syracuse University. A classroom development specialist there, with no Python experience, used Claude Code to prototype control system software. The case study says Claude Code saw immediate uptake from both developers and non-developers upon release at the university. Andrew Joncas, Assistant Vice President of Enterprise Data and AI, recalled how quickly it happened: "I went by the conference room, and the monitor outside said 'Claude Code session on writing Extron control system software.'" He added, "It had been one week."